"p90 under 10 s" is an example of a latency target for a Claude API application, and a target of this kind settles two things: the metric being timed and the percentile at which it is judged. `/claude-api latency-optimize` takes both from the user's words, checks that the timing data covers enough tasks to show that percentile, and starts from the changes that move it. Each result is then reported plainly as meeting the target or not. Going further after it is met is the user's call.